In Anthropic's SDKs, the tool runner (beta) assumes three responsibilities for Claude tool use: the agentic loop, error wrapping, and type safety. The agentic loop is the cycle in which Claude calls tools and their results are sent back. An application that doesn't use the runner must process Claude's tool calls itself, supply the tool results itself, and manage the conversation itself. That manual route remains the right one for human-in-the-loop approval, custom logging, or conditional execution.